**Need a sample `/.well-known/oauth-authorization-server` body for OAuth over an MCP tunnel (Claude Platform). Anyone have one?**

This is the split-endpoint form, where the browser-facing endpoint keeps your allowlisted hostname and the rest use the tunnel:

```json
{
  "issuer": "https://auth.<tunnel-domain>",
  "authorization_endpoint": "https://<your-allowlisted-host>/authorize",
  "token_endpoint": "https://auth.<tunnel-domain>/token",
  "registration_endpoint": "https://auth.<tunnel-domain>/register",
  "code_challenge_methods_supported": ["S256"]
}
```

Your authorization server returns this document. The `issuer`, `token_endpoint` and `registration_endpoint` fields sit on `auth.<tunnel-domain>`, which goes with an `auth` entry under the tunnel proxy's `routes`. Only `authorization_endpoint` carries your existing host. Replace `<tunnel-domain>` with the domain assigned to your tunnel. MCP tunnels are in research preview on Claude Platform.